`runCtx`, created with `context.WithCancel(ctx)`, is the context passed to `NewToolRunner` when the Go SDK's session tool runner for Claude Managed Agents works beside an application's event loop. The loop, here a function you write called `followSession`, runs in a goroutine that defers `stop()`, so the runner stops when the function returns. `followSession` must therefore send the `user.message` and keep reconnecting until the turn is over.

```go
runCtx, stop := context.WithCancel(ctx)
go func() {
    defer stop()
    followSession(runCtx)
}()

runner := client.Beta.Sessions.Events.NewToolRunner(runCtx, session.ID, anthropic.SessionToolRunnerOptions{
    Tools: []anthropic.BetaTool{runTests},
})
```